**I want a "searching tools…" indicator in my chat UI. Which streamed event starts it?**

*Using the Messages API with streaming and the regex tool search tool.*

Trigger it on the `content_block_start` event whose block has type `server_tool_use`. The block's ID begins with `srvtoolu_`, and its name identifies the search tool, such as `tool_search_tool_regex`. The pattern isn't in that event; it arrives afterward in `content_block_delta` events, as an `input_json_delta` with the JSON text in `partial_json`:

```sse
event: content_block_start
data: {"type": "content_block_start", "index": 1, "content_block": {"type": "server_tool_use", "id": "srvtoolu_xyz789", "name": "tool_search_tool_regex"}}

event: content_block_delta
data: {"type": "content_block_delta", "index": 1, "delta": {"type": "input_json_delta", "partial_json": "{\"pattern\":\"weather\"}"}}
```

Show the indicator on the first event, and add the search term (`weather` here) once the delta text has come in.